**First grading pass shows `iteration: 0`. Bug?**

No, that's expected. The `iteration` field on `span.outcome_evaluation_start` is 0-indexed, so the first pass is 0, the second is 1, and so on. In Claude Managed Agents (beta), this event signals that the grader, a separate context that scores the agent's work against your outcome's rubric, has begun scoring that iteration. The payload also includes `outcome_id`, the server-assigned identifier of the outcome being graded.

For a human-friendly label, add one. In Python, with the event held as a dict:

```python
if event["type"] == "span.outcome_evaluation_start":
    print(f"{event['outcome_id']}: grading round {event['iteration'] + 1}")
```

The verdict for that round arrives later in `span.outcome_evaluation_end`.